**Worked example: reading traffic on a Unified Mode media socket in Zoom RTMS**

Suppose a small project uses Zoom RTMS to receive a meeting's media on its own server. It picks Unified Mode, in which one media WebSocket carries all media types next to the signaling WebSocket that controls the session. The RTMS reference in the partner-built Zoom plugin (anthropics/knowledge-work-plugins) suggests this mode as a simpler implementation for small projects, and for real-time audio+video muxing where sync matters.

The media connection opens with a handshake. The client sends a Media Handshake Request, `msg_type` 3, with `media_params` included. The Media Server sends back a Media Handshake Response, `msg_type` 4.

Later the socket delivers messages with the `msg_type` values 14, 15, 17, 12, 16 and 18, in that order. The client interprets them as follows:

| `msg_type` | Meaning |
|---|---|
| 14 | Audio Data |
| 15 | Video Data |
| 17 | Transcript Data |
| 12 | Keep Alive Request |
| 16 | Screen Share Data |
| 18 | Chat Data |

Five of the six messages hold media content. The fourth is a heartbeat from the server, and it needs an immediate answer in the form of a Keep Alive Response, `msg_type` 13:

```javascript
ws.send(JSON.stringify({
  msg_type: 13,
  timestamp: receivedMessage.timestamp
}));
```

The project needs this reply on its signaling socket too, because both connections use the same exchange of 12 from the server and 13 from the client. The reference warns that failing to respond closes the connection.